**Pointing to a resource versus identifying one in FHIR**

To point at another FHIR resource, such as patient 123, the JSON carries `reference` in the form `ResourceType/id` together with `display`: `{"reference": "Patient/123", "display": "John Smith"}`. That shape is the Reference data type. A pairing of a `system` URL with a `value`, as in `{"system": "http://hospital.example.org/mrn", "value": "12345"}`, is instead the Identifier data type. Both shapes are given among the data type patterns of the fhir-developer skill, Anthropic's FHIR API development guide in the Claude for Healthcare plugin.